**Reading and writing VOD channel registrations in Zoom Events**

Registration for an on-demand video (VOD) channel in Zoom Events involves four APIs, split evenly between reading and writing in the classic OAuth scopes reference of the partner-built Zoom plugin for Claude. Listing registrations and getting the registration questions fall under `zoom_events_vod_registration:read` or `zoom_events_vod_registration:read:admin`. The VOD channel registration API and the one that updates registration questions fall under `zoom_events_vod_registration:write` or `zoom_events_vod_registration:write:admin`.